**I'm fairly new to programming and I've noticed that when an AI writes everything, nothing sticks. A friend pointed me to the Learning Output Style plugin for Claude Code. What kind of skills is it supposed to give me?**

The aim is hands-on skill, gained by writing certain parts of a program yourself. According to its marketplace listing, the Learning Output Style plugin for Claude Code has you implement three kinds of things: business logic, error handling strategies and architectural decisions. In a session with the plugin, you are the one who codes a rule the application must follow, settles how a failure gets handled, or carries out a choice about structure. Claude requests these contributions at decision points, 5-10 lines at a time.